Two teams at a logistics company are blaming each other. The server team's Model Context Protocol (MCP) server refuses unauthenticated calls without pointing anywhere, and the client team's agent simply gives up. Their manager asks who was supposed to do what.

MCP proposal SEP-985 (created 2025-07-16, status Final) assigned both duties:

```
Clients MUST interpret the WWW-Authenticate header, and fallback to probing for metadata if not present.
Servers SHOULD return the WWW-Authenticate header
```

`WWW-Authenticate` is the HTTP header on a 401 response that can carry the location of the protected resource metadata, which names the authorization server. Under this rule, the client team has the firm obligation: read the header, and probe `/.well-known/oauth-protected-resource` when it is absent. The server team is encouraged to send the header but is not required to if that is infeasible. SEP-985 is a historical record; the current MCP specification is authoritative.